**My Zoom App needs a key for signing sessions. I'm guessing I generate that myself and Zoom doesn't hand it to me?**

That's correct. The variable is `SESSION_SECRET`, and the Zoom Apps SDK environment variables reference in the partner-built Zoom plugin, part of Anthropic's knowledge-work-plugins repository, lists its purpose as session signing and encryption. Its guidance is to generate the value and manage it in your own secret manager. This sets it apart from `ZOOM_APP_CLIENT_ID` and `ZOOM_APP_CLIENT_SECRET`, which are found in Zoom Marketplace under App Credentials. The reference labels `SESSION_SECRET` as recommended, while the "Yes" for required goes to the client ID, the client secret and `ZOOM_APP_REDIRECT_URI`.